**We already have alerting, paging and a team chat tool. Can the incident skill in Anthropic's Engineering plugin do anything with those?**

It can, provided they are connected. The incident-response skill refers to connectors by placeholder names and assigns actions to three of them. If `~~monitoring` is connected, it pulls alert details and metrics and shows graphs of the affected metrics. If `~~incident management` is connected, it creates or updates the incident in PagerDuty/Opsgenie and pages on-call responders. With `~~chat` connected, it posts status updates to the incident channel and creates a war room channel. The skill points to `CONNECTORS.md` for explaining unfamiliar placeholders and for checking which tools are connected.